Most quizzes from an education publisher's question generator are produced under one workspace, but a pilot series must be sent with a different workspace id. The C# service shares a single Claude client, so the developer worries that changing its header for the pilot would redirect all the other quiz traffic too.

`WithOptions` in the Anthropic C# SDK avoids that. It produces a copy of the client with different options, and the original client is unchanged. The lambda receives the current options and returns a modified version through a `with` expression, here replacing `ExtraHeaders`, the headers sent on every request.

```csharp
var otherWorkspace = client.WithOptions(options => options with
{
    ExtraHeaders = new Dictionary<string, string> { ["anthropic-workspace-id"] = "wrkspc_other" },
});

var message = await otherWorkspace.Messages.Create(new MessageCreateParams
{
    Model = "claude-opus-5-6",
    MaxTokens = 1024,
    Messages = [new UserMessageParam { Content = "Write three quiz questions on fractions." }],
});
```

Pilot requests go through `otherWorkspace`, while regular quizzes keep using `client`.